**Do I have to wrap the thinking config in some param object before assigning it? Anthropic C# SDK.**

No wrapper is needed. The `Thinking` property of `MessageCreateParams` takes a `ThinkingConfigParam?`, and that type converts implicitly from the concrete variant classes, meaning the classes for each thinking mode, such as `ThinkingConfigAdaptive`. You assign the concrete object directly and the conversion happens for you:

```csharp
using Anthropic.Models.Messages;

var parameters = new MessageCreateParams
{
    Model = "claude-opus-5-6",
    MaxTokens = 16000,
    Thinking = new ThinkingConfigAdaptive { Display = Display.Summarized },
    Messages = [new UserMessageParam { Content = "Is 391 prime?" }],
};
```

The conversion doesn't tell you which variant a model accepts. Claude Opus 5.6, for example, returns a 400 for `ThinkingConfigDisabled` and for a thinking budget.